**Checking the name, timestamps and archive state of a vault credential**

Whether an Anthropic vault credential has been archived shows in `archived_at`: null means not archived, and otherwise it says when archiving happened. Two timestamps in RFC 3339 format appear as `created_at` and `updated_at`. A human-readable name is in `display_name`, arbitrary key-value pairs are in the Map of String `metadata`, the authentication configuration is in `auth`, and the unique identifier is in `id`. These are the top-level read-only attributes of `anthropic_beta_vault_credential`, a data source of the public beta Anthropic Terraform provider.

```hcl
data "anthropic_beta_vault_credential" "example" {
  credential_id = var.credential_id
  vault_id      = var.vault_id
}

output "archived_at" {
  value = data.anthropic_beta_vault_credential.example.archived_at
}
```